**Anatomy of an Agent's Prefix: The Acme Insurance Claims Adjuster**

The Claude Cookbook guide "Cost Optimization on the Claude API," published August 9, 2026, teaches cost reduction through one running example. That example is a claims adjuster agent for Acme Insurance, a fictional auto-insurance company, chosen to resemble the kind of work that Anthropic's Applied AI team might meet in the field. The notebook uses Anthropic's Python SDK and sets `claude-opus-5` as its default model.

The guide gives a name to the part of an agent that exists before any conversation begins: the *prefix*. An agent's prefix is its system prompt together with its tool schema. Both are fixed, and both are in place before a single user turn is added.

For the Acme adjuster, the system prompt does three jobs:

1. It assigns the agent's persona.
2. It specifies the shape that responses should take.
3. It embeds a complete underwriting manual of about 12K tokens, read from `assets/policy_manual.md`.

The tool schema is the other half. Eight investigation actions let the agent gather evidence through tools, for example by pulling the claim, the policy, the fraud score, the repair estimate or the photos. Alongside them sit four terminal verdicts, which the agent loop watches for:

- `approve_claim`
- `deny_claim`
- `route_to_supervisor`
- `refer_to_siu`

A reader who wants to describe this agent's prefix therefore lists a persona, a response format, a roughly 12K-token manual and the tool schema. The claim that a user later submits is not part of it.